**`desktopSessionCleanupPeriodDays` works together with `cleanupPeriodDays`**

`desktopSessionCleanupPeriodDays`, Claude Code's age limit for transcripts from Claude Desktop's Code tab, does not act alone. A transcript is deleted once its modification time is older than both this limit and `cleanupPeriodDays`, the general retention period. With `cleanupPeriodDays` at its default of 30, the configuration below still keeps transcripts for 30 days. Counting from the day the limit takes effect, transcripts of old sessions that the Code tab already lists can stay for up to the longer of the two periods.

```json
{
  "desktopSessionCleanupPeriodDays": 7
}
```